**Can I inspect a stored Claude thinking block's `signature` to work out which `display` setting the request used?**

No. The `signature` is the same whichever `display` value was set. Choosing `"summarized"`, `"omitted"`, `"updates"` or `"titles"` alters the text that you get to see and leaves the signature as it is. If you need to know the setting later, record it yourself next to the request.

The signature exists for the Claude API's use. It holds the full thinking, encrypted, and the API reads it to verify that Claude wrote the block and to bring the reasoning back on later requests. For your code it is an opaque value: don't parse it, and don't write anything that depends on its length.